A freelance developer has a freshly built Claude plugin folder on his laptop and no marketplace to put it in. He wants to try it himself and also hand it to a client who works only in claude.ai.

Both needs are met by installing from a file. For chat and Cowork, the client takes a zip of the plugin folder, goes to the plugins page at claude.ai/customize/plugins, and chooses **Add > Upload plugin**. The largest file that this upload accepts is 200 MB.

For his own test in Claude Code, the developer starts a session pointed at the folder:

```
claude --plugin-dir <path>
```

This loads the plugin for one session only, so he passes the flag again whenever he wants another trial run.